Kling 3 Pro is the model the QuickDesign skill (for @quickdesign/cli) recommends in a few specific situations. One is a budget-tight job with simple animation and no spoken voiceover. Another is b-roll that is not UGC (user-generated-content-style video), such as a product rotation, an atmospheric loop or abstract motion. A third is a user who explicitly names Kling. The skill also lists a condition: voice continuity and multi-product reference fidelity must not be required.